**Q: Our Claude apps gateway can only get out through a forward proxy. Can the gateway stop resolving hostnames itself and leave that to the proxy?**

Yes. Claude Code 2.1.277 (September 18, 2026) added an environment variable for Claude apps gateways whose only egress, meaning their only outbound path, is a forward proxy:

```bash
export CLAUDE_GATEWAY_PROXY_IS_EGRESS_BOUNDARY=1
```

With the variable set to `1`, every outbound request hands the proxy the hostname instead of resolving it locally. It applies to all outbound requests from the gateway, and it is meant for the setup you describe, where the forward proxy is the gateway's only way out.